# Two OAuth clients compared: questions about Claude Desktop on 3P sign-in

Claude Desktop on 3P offers two in-app sign-ins for Google Cloud's Agent Platform (formerly Vertex AI). In-app Google sign-in uses Google accounts, and in-app Workforce Identity sign-in uses your own identity provider (IdP). Each relies on an OAuth client that you set up, and the two clients follow different rules.

**Where is the client created?**
For Google sign-in, it is created in the Google Cloud Console under **APIs & Services → Credentials → Create credentials → OAuth client ID**, with **Desktop app** as the application type. For Workforce Identity sign-in, it is a native OAuth client registered in your IdP.

**Is there a client secret?**
Google issues a Client secret alongside a Client ID that ends in `.apps.googleusercontent.com`. The Workforce Identity flow sends no secret, so its client must be public, with no client authentication and with PKCE required.

**May the Google secret go into a configuration profile?**
Yes. For installed applications Google does not regard the secret as confidential. The protection comes from PKCE and from the loopback redirect, which makes a managed configuration profile a safe place to distribute it.

**Who registers redirect URIs?**
The Google client needs none added, because Desktop-app clients automatically allow loopback redirects to `http://127.0.0.1:<port>`. The Workforce Identity client needs one for browser sign-in, since the redirect arrives at `http://127.0.0.1:<port>/callback` on a port the operating system selects each time. If the IdP allows any loopback port, as Microsoft Entra ID does under **Mobile and desktop applications** (the RFC 8252 pattern), register `http://127.0.0.1/callback` and leave `redirectPort` in `inferenceVertexWorkforceOidc` unset. IdPs that need an exact URI, such as Okta or PingFederate, require a fixed `redirectPort`.